Someone with a video in their MegaScenes library who wants a higher-resolution version of it can find a plugin for that job in the Claude marketplace. It upscales the chosen video and puts the finished result back into the user's MegaScenes library. The plugin is called HD Video Upscaler, and its listing is at claude.com/marketplace/plugins/hd-video-upscaler.